Jonas wanted Google Cloud to accept all of his organization's Claude agents, so he pasted the organization's prefix into the provider's attribute condition. Afterwards every exchange was refused. His condition read:

```
assertion.sub == "wimse://identity.anthropic.com/org/<your organization ID>/agent/"
```

In Claude Tag's federated agent access, the token's subject (`sub`) identifies the agent, and it always continues beyond the **Subject prefix** with an agent's ID. An equality test against the bare prefix can therefore never be true. Jonas has two correct forms. To match on the prefix, he uses `startsWith`:

```
assertion.sub.startsWith("wimse://identity.anthropic.com/org/<your organization ID>/agent/")
```

To admit one particular agent, he keeps `==` and compares against that agent's full subject, after checking that it starts with the prefix.